**Q: What will I see for each person on my call list?**

A: The `call-list` skill in Anthropic's Small Business plugin produces a call card for every selected lead, following this template:

```
{Rank}. {Contact Name} — {Company}
Deal: {currency code} {amount} | Stage: {stage} | Last contact: {X days ago}
Signal: {most recent activity}

TALKING POINTS
• {point from email/deal context}
• {point from email/deal context}
• {open question to ask}

GOAL FOR THIS CALL: {one sentence — advance to next stage / re-engage / close}
```

The card opens with rank, contact name and company. Next come the deal's currency code and amount, its stage, and the days since last contact. The signal is the most recent activity. Two talking points come from email or deal context, and the third is an open question. A one-sentence goal ends the card: advance to the next stage, re-engage or close.